The Compliance API Activity Feed on Claude Platform records activities for changes in an organization's Security posture, and Anthropic provides sample detection rules that turn those activities into alerts. Two things are assumed to be in place first: the Compliance API is enabled, and a security information and event management (SIEM) system stores the activities. Every sample rule pairs a plain description with a query, and the queries belong to no particular query language.